An IT procurement officer at a mid-sized manufacturer faced a familiar choice: purchase a ready-made AI assistant or have the in-house developers make one. She asked what similar companies had done.

The most common answer in Anthropic's 2026 State of AI Agents Report was both. A hybrid approach, buying off-the-shelf solutions and also building internally with APIs or developer toolkits, was taken by 47% of organizations. Another 21% relied on pre-built off-the-shelf agents, and 20% built their own using APIs, open-source models or developer toolkits that require coding expertise. Hybrid use rose with size: 33% of startups and SMBs (small and mid-sized businesses), 47% of mid-market companies and 54% of enterprises. Building their own was most common at startups and SMBs, at 25%, versus 20% for mid-market and 18% for enterprises.